**Q: We're about to roll out Claude Code to our engineers. What adoption problems does Anthropic say to watch for?**

Chapter 5 of Anthropic's guide on scaling agentic coding across an organization, titled "Avoiding common challenges to adoption," names three ways to sidestep common problems in a Claude Code rollout. The first is to avoid the "do everything" trap, where new users hand the tool massive, unbounded tasks. The second is to overcome the context gap, which opens when users give vague reports such as "This isn't working." The third is to prioritize prompt engineering, meaning developers learn to communicate effectively with the AI instead of expecting Claude Code to read their minds.